**Reading the text of a Claude reply in Rust**

Printing what Claude Opus 5.6 said takes one call on the returned message, after a client exists and the request has been built and awaited. These lines run inside an async `main`:

```rust
let client = Client::from_env()?;
let params = MessageCreateParams::builder()
    .model(Model::ClaudeOpus5_6)
    .max_tokens(1024)
    .messages([MessageParam::user("Hello, Claude")])
    .build();
let message = client.messages().create(params).await?;
println!("{}", message.text());
```

Import `Client` from `anthropic`, and take `Model`, `MessageParam` and `MessageCreateParams` from `anthropic::types::messages`. In Anthropic's Rust SDK, which is in beta, the accessor for the text is `message.text()`.